**A backlog monitor that gets a 403 on one GET**

A video-subtitling company wants an alert when jobs pile up for its self-hosted sandbox workers, the processes that take work items from an environment's queue. The monitor runs with `roles/claude.viewer` and calls `GET /v1/environments/{environment_id}/work/poll`, which returns HTTP 403.

On Claude Models on Google Cloud (Anthropic managed), polling is a worker action. It needs the IAM permission `environments.processWork` despite being a GET route, and Viewer lacks that permission. A monitor only has to observe the queue, and three routes do that with just `environments.get`, which Viewer holds:

```
GET /v1/environments/{environment_id}/work
GET /v1/environments/{environment_id}/work/{work_id}
GET /v1/environments/{environment_id}/work/stats
```

They return the work queue, a single work item and the queue statistics. Switching the monitor to these routes fixes the error with no broader role, and polling stays with workers holding `roles/claude.user` or `roles/claude.admin`.